`/demand-intake` is a skill in the litigation-legal plugin of Anthropic's claude-for-legal GitHub repository. It collects context before a demand letter is drafted: the parties, the facts, the basis for the claim, leverage, BATNA (best alternative to a negotiated agreement) and privilege filters. The answers are written to a structured file named `intake.md`, which a separate skill, demand-draft, reads when it produces the letter.